**Q: After updating, Claude Code rejects every prompt I type, even though my own cloud credentials are valid and used to work. Our company uses the Enterprise Admin Console. What's going on?**

Your organization's connection may use in-app sign-in to the cloud provider. Where Claude Code signs developers in this way, it refuses each prompt until you sign in with `/login`, and your own cloud credentials don't sign model requests. This starts at Claude Code 2.1.340 for in-app Google sign-in, and at 2.1.345 for Workforce Identity or Entra ID unless the flow is `broker` without browser sign-in allowed.

With in-app Workforce Identity or Entra ID sign-in, Claude Code then also sends your access token to the organization's OpenTelemetry collector if **Collector authentication** is set to **Reuse the inference credential**.